`claude_ai_skill_publish_policy` says what happens when a member publishes a skill or plugin to the organization. It has the type `skill_publish_policy`, matches the admin setting "Publishing", and is returned by the Compliance API from `GET /v1/compliance/organizations/{organization_id}/settings`. `open` publishes the item without review, `review` holds it for an administrator's approval, and `off` refuses it. A member's role can limit this further.

```json
{
  "type": "skill_publish_policy",
  "name": "claude_ai_skill_publish_policy",
  "value": "review"
}
```